**Q: My understanding is that the S&P Global plugin's earnings preview is meant to be short and bullet-heavy, like a sell-side note. Have I got that right?**

You have. The writing guidelines of the earnings-preview-single skill, part of the S&P Global plugin in Anthropic's financial-services repository, target 4-5 printed pages and prefer bullets to paragraphs wherever possible. They say "Every sentence must carry weight" and that a section which feels long should be cut. The tone is professional sell-side equity research style, described as analytical, direct and data-driven. Emojis are banned anywhere in the report, because it is a professional research document.